**When an assistant turn needs editing after a fallback**

Only one situation calls for changes to an assistant turn before resending it after server-side fallback (beta) on the Claude API: a model refused midway through a stream, leaving content ahead of the final handover marker. Even then, three things survive. All `text` blocks are retained, everything after the final marker is retained, and the markers themselves keep their original positions. That marker, which records one model handing over to another, is the `fallback` content block.